Sending a replacement secret through Anthropic's beta Terraform provider depends on a version marker. Every secret is supplied from a variable declared with `ephemeral = true` and assigned to a write-only argument, recognizable by a name ending in `_wo`. Alongside it sits a companion argument ending in `_wo_version`. Set that companion when the secret is first configured, and change it each time a new value should go out. Write-only secrets require Terraform 1.11 or newer, and the Terraform Registry page for each resource lists the actual argument names.